Every museum audio tour that Priya's app produces runs to thousands of words. Deciding the route and the storyline is the hard part; writing narration for each stop is mostly volume. She wonders whether involving a top-tier model means that it has to write all of those words.

With the advisor tool (beta) in the Claude API, it does not. The work is divided between two models. The executor, a faster and lower-cost model, does most of the token generation. The advisor, a higher-intelligence model, is consulted for planning. In her app the executor would write the narration and turn to the advisor for guidance on structure.

She sets `claude-sonnet-5` as the request's top-level `model` and adds this tool:

```json
{"type": "advisor_20260301", "name": "advisor", "model": "claude-opus-5-5"}
```

The pairing is valid; an advisor has to be at least as capable as its executor.